**Bringing an in-house plugin into claude.ai and Cowork**

A plugin that a company keeps in a GitHub repository, in a GitLab repository or packed as a zip file can be added to its Claude organization for members who work in claude.ai and Cowork. This works on Team and Enterprise plans, and an Owner does it. The page for the job is Organization settings > Plugins & skills.